Designing a database table for a dental-supply distributor, a developer plans to use the `apc_` identifier of each login that Claude calls from Slack as a permanent key. Office managers sometimes paste in new passwords themselves through claude.ai.

That habit makes the identifier unstable. Each login is a credential on a Claude Tag Bundle. Updates sent through the Claude Tag API (beta, Claude Enterprise organizations only) preserve the ID, but when a person replaces the secret in claude.ai, the credential gets a new ID and the old one returns `404`. Listing the Bundle's credentials reveals the current ID. In Python:

```python
import anthropic

client = anthropic.Anthropic()

credentials = client.beta.organization.claude_tag.bundles.credentials.list(
    "capp_011CZkZjLP1cWxj5EtMmdgbq"
)

for credential in credentials:
    print(credential.id, credential.display_name)
```

The table should let the ID be overwritten, and the code should list again after a `404`.